Employees using AI on their own, "completely outside their company's network," is the outcome to expect when a company simply refuses AI, according to one technologist at Cyera. For that reason he did not regard saying no to AI as a strategy. The speaker was Joe Tustin, Cyera's Principal Technologist, Applied AI, quoted in Anthropic's case study on how Cyera deployed Claude Enterprise.